**A pairing session on `ant` settings and tokens**

Tomás had edited his profile in the `ant` CLI, the command-line client for the Claude API, and still could not see an agent that he had created in the research workspace. A profile is a named pair of stored settings and stored tokens.

**Tomás:** I ran this, and the agent is still missing.

```sh
ant profile set workspace_id wrkspc_01... --profile work
```

**Mei:** That command changed the config only. It edits keys like `workspace_id`, `base_url` and `organization_id` on a profile that already exists, but credentials issued earlier stay bound as they were.

**Tomás:** So the agent wasn't deleted?

**Mei:** Probably not. When an agent, session or file seems to disappear, the token is usually scoped to a different workspace from the one that created it. `ant auth status` shows the active workspace. To mint a token for the new target, log in again under that profile.

```sh
ant auth login --profile work
```

**Tomás:** I still need the old workspace. Can `profile set` make me a second profile?

**Mei:** No, it never creates one. The login does: `ant auth login --profile research` creates the profile when it is absent and shows an organization and workspace picker in the browser. Adding `--workspace-id wrkspc_01...` binds it directly, with no picker.

**Tomás:** After that, am I finished with logins?

**Mei:** Not permanently. Refresh tokens reach a hard expiry, and using them doesn't push the date back. When a profile that used to work begins failing auth, re-run `ant auth login` first. Ruby gem users have that SDK's own guidance to read before doing so.